Man Group's governed skills framework and core data layer for Claude Code are the subject of Tushara Fernando's Code with Claude session in London. The session's description gives two figures for their reach at the time: they had been scaled across about 750 developers and quants (quantitative analysts), and across more than 100 skills. Man Group is a regulated investment firm.